# Worked example: pricing a broken Claude prompt cache

Consider a conversation of about 100,000 cached tokens on the Claude Messages API, using the 5-minute prompt cache. The cache matches byte for byte through tools, then the system prompt, then messages. One edit in the system prompt therefore invalidates all the messages after it, and they are written again.

**Step 1: find the write-to-read ratio.** Divide the 1.25x write multiplier by the model's read multiplier, both relative to the list input price.

- Claude Haiku 5.5: 1.25 / 0.1 = 12.5
- Claude Opus 5.5 and Claude Sonnet 5.5: 1.25 / 0.05 = 25
- Claude Fable 5.1, Claude Fable 5.2, Claude Mythos 5.1 and Claude Mythos 5.2: 1.25 / 0.025 = 50

**Step 2: compare with measurements.** Anthropic tested a conversation of this size on Claude Fable 5.1, Claude Opus 5.5 and Claude Sonnet 5.5. Editing the system prompt cost about 25 to 50 times as much as sending identical text as a mid-conversation system message. Changing effort at the top level cost 20 to 40 times as much as changing it in a message. The highest figures were $1.26 USD for the system prompt edit, $1.02 USD for the top-level effort change and $0.026 USD for either change in a message.

**Step 3: count how often it happens.** A single edit invalidates the cache at one point in the conversation. A timestamp or queue position placed ahead of the stable prefix does so on every request. In Anthropic's test, a 25-token status line opening the system prompt forced a write of the whole conversation each time, and relocating it to the end of the newest user turn preserved the cache read.